**Q: Is the reconciliation skill in Anthropic's finance plugin just for bank recs?**

No, bank reconciliations are only one of its uses. The skill, part of the finance plugin in the anthropics/knowledge-work-plugins repository, is also meant for GL-to-subledger reconciliations, where a general ledger (GL) control account is checked against its detailed subledger, and for intercompany reconciliations between related entities. A fourth use is identifying and categorizing reconciling items, the differences found when two balances are compared. The skill's methodology also extends to aging analysis of those items and to escalation.